**What a `write:claude_tag` key can cause to run**

The `write:claude_tag` scope reaches further than editing a list of IDs. With it, an Enterprise Admin API key can add a plugin to a Claude Tag Bundle, which supplies Claude's tools in the Slack channels and workspaces where it's attached. A plugin can bring hooks and MCP servers, and these run in every session that uses the Bundle. The key can thus add code to Claude's Slack sessions and should be handled as a security-sensitive credential. This applies to the Claude Tag API, a beta for Claude Enterprise organizations only.